Dmitri builds a sheet-music annotation service, and his editor isn't Claude Code, though it does support Agent Skills. He has been copying API snippets from old projects and wants Claude to work from current reference material. He would also like to read that material first.

The `claude-api` skill serves both wishes. It is an open-source Agent Skill with up-to-date reference for the Messages API and Claude Managed Agents (beta). Its source lives in the `anthropics/skills` repository on GitHub, and it can be installed in any environment that supports Agent Skills. One `npx` command installs it from there:

```bash
npx skills add https://github.com/anthropics/skills --skill claude-api
```

The `--skill claude-api` part names the skill to add from the repository. Claude Code users can skip this step, since the skill comes bundled there.